# Two request-limiting errors in Claude Code

Claude Code has two errors that report requests being limited, and they point to different causes.

The first is a short-lived throttle applied by the API:

```text
API Error: Server is temporarily limiting requests (not your usage limit)
```

This throttle has no relation to the plan quota. A real limit response carries unified quota headers, and Claude Code recognizes the throttle because those headers are missing. As of v2.1.199, Claude Code retries it automatically with backoff before displaying anything, regardless of how the user authenticates. Earlier versions retried only for API key and Enterprise sign-ins, and a session signed in with a claude.ai subscription failed the turn the first time the throttle occurred. The remedy is a brief wait and another attempt, followed by a look at status.claude.com if the error continues.

The second error means that the API provider, a gateway or a proxy is limiting requests:

```text
API Error: Request rejected (429) · this may be a temporary capacity issue. If it persists, check https://status.claude.com.
```

Its closing sentence says where to check service health, and it depends on the configuration. With Amazon Bedrock, Google Cloud's Agent Platform or Microsoft Foundry, the sentence names that provider's service status in place of the Anthropic status page. With a custom `ANTHROPIC_BASE_URL`, it names the gateway host.

A proxy, load balancer or gateway that sits between Claude Code and the API can also answer with an HTML 429 page of its own. Claude Code then prints that page's title after the `·`, when the page has one, for example `Too Many Requests`. Before v2.1.281, the full markup of the page was printed in that position.